**Message previews and thinking previews in Managed Agents**

Two preview types in the Claude Managed Agents beta Sessions API are grouped under one shared name. One is the agent message preview, `BetaManagedAgentsAgentMessagePreview`. The other is the agent thinking preview, `BetaManagedAgentsAgentThinkingPreview`. Where a value may be either one of them, the Sessions API types it as the union `BetaManagedAgentsStartEventPreview`.